Circleback is a meeting intelligence platform built on Claude and the subject of a Claude Platform customer case study published by Anthropic. The product takes the conversations that happen in meetings and transforms them into structured, actionable insights. Its stated aims are to help teams get more value from their meetings, to save them hours, and to eliminate information silos, meaning knowledge that stays trapped in one tool or team and never reaches the rest of the organization.